When a paused screen share continues, a fresh subscription is not always needed. The Zoom plugin's Windows example for the Zoom Video SDK does nothing for an untracked share or for one still marked as subscribed. Only a tracked share with `isSubscribed` set to false passes the check `sub && !sub->isSubscribed`, after which the share canvas is subscribed again:

```cpp
canvas->subscribeWithView(mainShareWindow_,
    ZoomVideoSDKVideoAspect_Original);
sub->isSubscribed = true;
```

`ScreenShareManager` runs this logic on `ZoomVideoSDKShareStatus_Resume`, in its `HandleShareResume` method.